**Quick one: OK to stick the auth token in the endpoint URL of my Claude OpenTelemetry destination?**

No. Put credentials only in header values. A destination tells the Claude API where your observability platform receives spans and how to authenticate, and the authentication belongs in the **Request headers** field of the Claude Console form. Those are the headers that the API sends with each request to your endpoint, for example the platform's API key header. A bearer token looks like this:

```
authorization: Bearer YOUR_OBSERVABILITY_API_KEY
```

After you save the destination, the Console doesn't show the header values again, so don't count on reading the token back from there.